**Giving a Claude Tag bundle a billing API key**

For Claude to call `billing.example.com` with a key, the bundle needs three pieces of information: a label in `display_name`, the hosts in `allowed_hosts`, and the secret in `auth`.

```json
{"display_name": "Billing API", "allowed_hosts": ["billing.example.com"], "auth": {"type": "bearer", "headers": [{"name": "Authorization", "value": "Bearer $BILLING_API_KEY"}]}}
```

`$BILLING_API_KEY` stands for an environment variable that holds the key. Give that key only the access Claude needs, since everyone who works with Claude where the bundle applies can trigger its use. The body is sent with `POST /v1/organizations/claude_tag/bundles/$BUNDLE_ID/credentials`, the add-credential call of the Claude Tag API, in beta on the Claude Enterprise plan.